**Troubleshooting code execution in the Messages API**

Code execution is the tool that lets Claude run Python it has written and answer from the output. Two situations can puzzle a developer who is new to it.

**Symptom: Claude's code cannot open a file that exists on your machine.**

*Cause.* The container, the environment where Claude's Python runs, is on Anthropic's side. A file that has not left your computer is absent from it.

*Fix.* Confirm that the file went through both required steps. First, the file must be uploaded with the Files API, which responds with a file ID. Second, that ID must appear in your message inside a `container_upload` block. If your program uploaded the file but never placed the ID in a block, the second step is the one that is missing.

**Symptom: the response has a `stop_reason` of `pause_turn` and no finished answer.**

*Cause.* A single request usually returns the completed answer. On a long-running turn, however, the API can pause and report `pause_turn` as the `stop_reason`.

*Fix.* Resume the turn with another request:

1. Take the content of the paused response.
2. Send that content back as an assistant message.
3. Include the same tools that the paused request used.

Claude then continues the work. Because the pause is the exception, a program that has only ever seen finished answers may have no branch for it, so check whether yours looks at `stop_reason` before treating a response as complete.